A commercial print shop runs its quoting agents on self-hosted Claude Managed Agents, and its IT lead plans to follow only the setup steps that look essential when he lets his login server hand them tokens. The login server is Keycloak, an open-source identity and access management server. It can accept workload authorization grants, which the deployment signs, but it doesn't check three of their fields. The setup steps make up for those gaps, so none of them can be skipped.

| Unchecked field | What replaces the check |
| --- | --- |
| `resource` | A realm for only one deployment's agents and one MCP server with one tenant |
| `typ` | Requiring the `platform` claim, which only grants carry |
| `agent_id` | A separate Keycloak user for each agent and subagent |

If the IT lead dropped the per-agent users, for example, nothing in Keycloak would stand in for the missing `agent_id` check.